**Questions and answers: the tools in Qlik MCP for Claude**

**What is Qlik MCP meant to do?**
Qlik MCP is the integration described in the Qlik listing in the Claude Marketplace. By the listing's account, it joins Claude's reasoning to Qlik's analytics engine, with the aim that decisions rest on an organization's approved data.

**How can its tools be recognized?**
Their names start with the prefix `qlik_`.

**Which tools concern apps and dashboards?**
On the app side there are `qlik_create_app`, `qlik_describe_app` and `qlik_cancel_app_reload`. For dashboards and filtering, the set includes `qlik_create_sheet`, `qlik_add_chart`, `qlik_add_filter`, `qlik_clear_selections` and `qlik_describe_exclusion`.

**Does it include glossary tools?**
Yes. The tools `qlik_create_glossary` and `qlik_create_glossary_category` are named for the glossary and its categories. Terms have `qlik_create_glossary_term` and `qlik_delete_glossary_term`, and `qlik_create_glossary_term_links` is named for term links.

**Are there tools for dimensions and measures?**
Both come as create-and-delete pairs. Dimensions use `qlik_create_dimension` and `qlik_delete_dimension`. Measures use `qlik_create_measure` and `qlik_delete_measure`.

**What other objects have both a create tool and a delete tool?**
Bookmarks have `qlik_create_bookmark` and `qlik_delete_bookmark`. Automations have `qlik_create_automation` and `qlik_delete_automation`. Data products have `qlik_create_data_product` and `qlik_delete_data_product`.

**Is there a tool for data objects?**
The list includes `qlik_create_data_object`, an entry distinct from the data product tools.